An IT helpdesk agent runs on Claude Managed Agents, and its developer plans to hand it relevant runbook passages at the start of the conversation, then draw clickable references from the agent's reply events.

Both halves of that plan need adjusting. Runbook passages belong in `search_result` blocks, the content type that pairs text with a `source` and `title`. The Messages API takes those blocks in a tool result or directly in a user message, but Managed Agents accepts them only in tool results. The runbook lookup therefore has to be a tool that returns the blocks, and each block should set `citations.enabled` to `true`:

```json
{
  "type": "search_result",
  "source": "kb://runbook-vpn-reset",
  "title": "VPN Reset Runbook",
  "content": [{"type": "text", "text": "Sign out of the VPN client, then restart it."}],
  "citations": {"enabled": true}
}
```

The reference links cannot come from `agent.message` events, because in Managed Agents those events don't include citations.